# How to Package a Custom Agent Skill for Upload to the Claude API

A custom Skill is an Agent Skill that you write yourself: a folder of instructions, scripts, and resources that extends what Claude can do. Uploading it through the Skills API makes it available in your workspace. These steps use a Skill directory called `financial_skill/`.

**1. Build the bundle.** A Skill bundle is a directory containing a `SKILL.md` file whose YAML frontmatter has a `name` and a `description`. Put any supporting scripts or resources in the same directory.

**2. Place `SKILL.md` correctly.** The file must be at the root of the upload or at the top of a single enclosing folder. The path `financial_skill/SKILL.md` satisfies the second case.

**3. Measure the size before compressing.** The total upload must be under 30 MB, and the limit applies to the uncompressed content. The size of a zip archive is not the number to check.

**4. Choose an upload form.** You can send a zip archive or individual file objects. This command creates the archive:

```bash
zip -r financial_skill.zip financial_skill/
```

If you would rather point at the directory, three tools handle that:

- Python SDK: `files_from_dir()`
- Rust SDK: `Upload::from_dir()`
- CLI: `ant apply`

In Python the helper is imported from `anthropic.lib`:

```python
from anthropic.lib import files_from_dir

files = files_from_dir("financial_skill")
```

**5. Attach the right file names.** Files are identified by the name you attach to them. In cURL that is the `;filename=` suffix, and in the SDKs it is the file name argument.